**Prompt cache pricing on the Claude API**

Prompt cache writes on the Claude API are billed as a multiple of the normal input rate, and the multiple depends on how long the prefix is stored. A five-minute cache costs 1.25× the input rate, and a one-hour cache costs 2×. Reading those tokens back on later calls costs only a fraction of the input rate. That fraction differs by model, so no single read price applies everywhere. The cheaper read is available only while the cached prefix remains unchanged.